In List code artifacts results from the Claude Compliance API, Claude Docs documents have `artifact_type` set to `claude_docs`, an empty `versions` list and a `null` `published_version_id`. A Claude Enterprise organization downloads a document's current text with this call, which is in beta:

```
GET /v1/compliance/apps/code/artifacts/{artifact_id}/content?multi_file_format=zip
```

The response is a ZIP archive containing one Word (.docx) file for each tab that holds text. Comments, uploaded files and edit history are left out.